Python packages to install in an Anthropic Cloud environment are listed in `pip`, Node.js packages in `npm`, Go packages in `go`, Ruby packages in `gem`, Rust packages in `cargo` and Ubuntu/Debian packages in `apt`. Each of the six is a List of String. They sit beside a `type` String that can only be "packages", inside the read-only block `config.cloud.packages` of the `anthropic_beta_environment` data source, which comes with the public beta Terraform provider `anthropics/anthropic`.